`source.application` and `source.client` together state the origin of a request in an Inference hooks prompt frame, the JSON that Anthropic posts to an AI security server before inference starts. The first names the Claude product, and the second names the kind of app. For example:

```json
{
  "source": {
    "application": "claude-ai",
    "client": "web"
  }
}
```

Inference hooks are available to Claude Enterprise organizations only.